# Pre-release checklist: does your Claude Code mod draw where you expect?

A mod's `ui.render` hook draws into render sites, the extension points of Claude Code's interface. Run through these checks for any site that isn't rendered by every app.

- [ ] **No Terminal-only site is promised to other users.** `InfoNotice`, `TurnDuration`, `ToolProgress` and `Placed` show in the Terminal alone. The same goes for `Ask`, which sits above a tool's permission prompt and needs Claude Code v2.1.333 or later.
- [ ] **`Backdrop` is described as a Desktop feature.** Neither the Terminal nor VS Code renders it.
- [ ] **Fullscreen is tested.** In the Terminal, `BesidePrompt` (a cell right of the prompt) and `Underlay` (a layer seen only where the interface is blank) render in fullscreen rendering. Desktop draws `BesidePrompt` but not `Underlay`.
- [ ] **The ordering sites match.** `BesidePromptList` and `UnderlayList` order those cells and layers and follow the app support of the site they order. All four need Claude Code v2.1.331 or later.
- [ ] **VS Code users aren't told about `PromptHint` or `SessionMode`.** Both render on Terminal and Desktop.
- [ ] **`AgentRow` is checked in the right places.** It appears in the Terminal and in the Focus view of VS Code, given v2.1.326 or later of Claude Code or the extension.
- [ ] **The hook survives a missing `e.viewport`.** That object has `columns`, `rows` and `isFullscreen`, yet the terminal and the Desktop app omit it until they have measured their window. There, `rows` is the full window height.

```js
const fullscreen = e.viewport?.isFullscreen;
```